The developer of a code review bot on the Claude API cut its wait with three changes. She removes each one in turn on her eval, adds up the seconds lost, and finds that the sum doesn't match the total gain. She suspects a bug in her spreadsheet.

The mismatch is expected. In a measured latency search, where many changes are weighed on an eval, a kept change's share is how the chosen result's seconds, quality and cost per task move when that change alone is removed. Every other change stays on during that measurement. Changes interact, so the shares needn't add up to the whole gain.

She reports each share as measured, with all three numbers: the movement in seconds, in quality and in cost per task. The removals run in the same passes over the eval as the result itself.